Moving a workload from an API key to a short-lived token won't get it past an address restriction. If the workload calls the Claude API's Skills, Files, Models, Token counting, Message Batches, or Messages endpoints from an unlisted address, the request is rejected whether it carries an API key or a Workload Identity Federation token. The restriction at work is the IP allowlist, the beta feature through which a Claude Platform organization names the IP ranges it trusts.